Claude Managed Agents carries a HIPAA status of "not eligible." The status extends to all Managed Agents sub-features, so it includes the agent toolset, the built-in tools such as `bash`, `glob` and `web_search` that Claude uses in a session. The zero data retention (ZDR) status of this beta product has an exception for self-hosted Managed Agents under Legacy ZDR, while the HIPAA status lists none.